**`client.Beta.Sessions.Threads.Events.List` (Anthropic Go SDK)**

`client.Beta.Sessions.Threads.Events.List` lists the events of one thread within a session. This beta method takes a context, a `threadID` string and an `anthropic.BetaSessionThreadEventListParams` value, with the thread ID as its sole positional ID. Behind it is GET /v1/sessions/{session_id}/threads/{thread_id}/events. The Anthropic Go SDK returns the events as `*pagination.PageCursor[anthropic.BetaManagedAgentsSessionEventUnion]`, together with an error.

```go
// params is an anthropic.BetaSessionThreadEventListParams value
page, err := client.Beta.Sessions.Threads.Events.List(ctx, threadID, params)
```